**Windsurf's Cascade can take pictures as input, not just text, correct?**

Correct, according to Anthropic's case study on Windsurf. After launch, Windsurf continued to enhance its platform and Cascade, its AI coding agent, with more of Claude's capabilities. The examples the case study gives are taking image inputs and using Claude's multimodal features, meaning features that handle more than one kind of input, such as images alongside text. These were additions made since launch, extending the reasoning and planning role that Claude plays in Cascade.